Several services, each holding its own API key for the same Claude Platform workspace, can be held to one inference location policy without editing each service's requests. The rule belongs in the workspace's settings in the Claude Console, where it covers every key. This workspace-level control is one of two replacements for the old organization-wide US-only opt-out, the other being `inference_geo` on individual calls. The settings are `allowed_inference_geos` (permitted geos) and `default_inference_geo` (the fallback). They aren't configurable on Claude Models on Google Cloud (Anthropic managed).